# Decision Guide: Which Read Endpoint to Call

Several GET endpoints in the Claude API beta reference read from session threads and memory stores. A session thread is identified under a session, while memories and memory versions are identified under a memory store. The questions below lead to the matching call.

**Do you want a thread's events as a list?** Call List Session Thread Events:

```
GET /anthropic/v1/sessions/{session_id}/threads/{thread_id}/events
```

**Do you want them streamed instead?** Call Stream Session Thread Events, whose path ends in `/stream`:

```
GET /anthropic/v1/sessions/{session_id}/threads/{thread_id}/stream
```

Choosing between the list and the stream does not change how tool results must be treated. With either endpoint, a built-in tool call's result may arrive as `user.tool_result` or as `agent.tool_result`, so the client needs handling for both event types.

**Are you after the memories in a store?** List Memories uses the path below. Check the method before sending, because a POST to this same path creates a memory.

```
GET /anthropic/v1/memory_stores/{memory_store_id}/memories
```

**Are you after memory versions?** Call List Memory Versions. The path hangs from the memory store rather than from an individual memory, so it needs the store's identifier and no memory identifier:

```
GET /anthropic/v1/memory_stores/{memory_store_id}/memory_versions
```

**Do you already have a version's identifier?** Retrieve a Memory Version adds it to the end of that path:

```
GET /anthropic/v1/memory_stores/{memory_store_id}/memory_versions/{memory_version_id}
```